**Long Claude API chats with a person waiting on each reply**

Picture an adjuster working through a queue of claims in one session that will eventually outgrow the context window. Compacting at a token threshold would stall the turn that crosses the limit, because that request must summarize before it answers. The better fit is to ask for the summary in a separate request that runs between turns, and to ask while there is still room for the unsummarized turns that go out in the meantime. This recommended approach is background compaction, built on the on-demand beta `compact-2026-09-04`.